Imagine an order-lookup custom tool given to an agent in Claude Managed Agents. The agent calls it, and the looked-up order has to get back into the session. While that result is outstanding, the session can be idle with `stop_reason: requires_action`, meaning it is blocked on an event from the application. The result goes to `POST /v1/sessions/{id}/events` in an event whose `type` is `user.custom_tool_result`.